**Q: I'm about to make my first contribution to anthropic-sdk-typescript, and I keep hearing that a generator writes much of it. How do I tell which files people maintain by hand?**

Four directories in the anthropic-sdk-typescript repository are hand-written, and the code generator never touches them: `src/lib/`, `src/helpers/`, `src/tools/` and `examples/`. Three methods in `src/resources/beta/messages/messages.ts` are hand-written too: `stream()`, `parse()` and `toolRunner()`.

Under `packages/`, where the platform clients live, the generator writes each package's `src/`, most of its tests, its `package.json` and its build files. Those build files are `build`, `tsc-multi.json`, the `tsconfig*.json` files, `vitest.config.mts` and `tests/vitest-globals.d.ts`.